**Is the version header enough for EFS bucket setup from a shell script?**

Q: My bash helper already adds `anthropic-version` to everything. I assumed that covers the Admin API calls for Enterprise Frontier Safeguards customer-owned storage on Google Cloud Storage. Am I missing anything?

A: You need a second header, and the version value has to match. Enterprise Frontier Safeguards (EFS) is in beta, and with cURL each request in the customer-owned storage setup sends both of these:

```
anthropic-version: 2026-10-21
anthropic-beta: efs-2026-10-01
```

Set your helper's version value to `2026-10-21` and add the `anthropic-beta` line to every call in the setup. These two headers are separate from authentication, which uses an access token with the `org:admin` scope from an account that has the admin role.